The Ultipa MCP (Model Context Protocol) server, according to its listing in the Claude marketplace, supports four groups of work. Users can provision and operate instances, run GQL queries and graph algorithms, manage backups and firewall rules, and view metrics and billing. The listing states that all of this is done through natural language.